Which identifier ties an approval to a waiting call in Claude Managed Agents? It is the ID of the streamed event itself. When `agent.tool_use`, `agent.mcp_tool_use` or `agent.custom_tool_use` arrives with `evaluated_permission === 'ask'`, its `id` (usually beginning `sevt_`) is what the client sends back. An ID beginning `toolu_` is not the one to use. The event's ID goes into `tool_use_id` on the `user.tool_confirmation` event, as in this TypeScript payload:

```ts
const confirmation = {
  type: 'user.tool_confirmation',
  tool_use_id: event.id,
  result: 'deny',
}
```